Filling in an empty brand record in Claude begins with picking a card, after which Claude starts work in the conversation next to the page. The cards include Sync from GitHub, Build from connectors and Upload brand files, and for that last one the files are added before choosing Create design system. They sit on the empty page of a new design system with the question "Not sure where to start?". Pro, Max, Ultra, Team and Enterprise plans have this in beta, and Free doesn't have it.